Clay is an AI-powered platform that helps RevOps and growth teams run highly personalized sales outreach at scale. According to Anthropic's case study of the company, filed under the Claude Platform, Clay uses Claude to meet its users' demand for AI-powered sales outreach that is both high in quality and cost-effective. The work that Clay's customers do with Claude includes identifying leads, enriching data and generating sales messages.